Every job posting that enters a recruiting site must become a record with the same fields: title, location, salary range and required skills. The developer has written a schema for that record. The prompt to Claude keeps growing with reminders such as "always include every field," and a retry loop sits behind it.

This need is covered by structured outputs, the Claude Platform feature to use when Claude's JSON has to follow a schema. Prompting techniques for consistency, such as spelling out a format or supplying examples, are not the recommended route in this case, so the developer should move to structured outputs on a model that supports it.

One exception applies. When a product needs more flexibility than a schema allows, the prompting techniques are the right tool. The job record has a fixed shape that a schema already describes, so the exception does not apply here.